**Q: Streaming on the Claude API: is it just raw text chunks that I concatenate?**

Not quite. Streaming in the Claude API is organized around defined event types, so a handler that you write should be built on those events. The event types are documented at `https://platform.claude.com/docs/en/build-with-claude/streaming.md`. That page is useful in two other ways. It has SDK examples, which show how streaming looks in code when you use the Claude SDKs, and it has best practices for streaming. To read it from a terminal, fetch the Markdown version:

```bash
curl https://platform.claude.com/docs/en/build-with-claude/streaming.md
```